**Task budgets take the model's point of view**

A task budget is an advisory token total for one agentic loop, set with `task_budget` in `output_config` on the Claude API (beta, header `task-budgets-2026-03-13`). Its accounting follows what Claude sees: thinking, tool calls, tool results and text. The contents of the request payload are not the measure. A client that resends the conversation produces a larger payload with each call, yet the countdown falls only by tokens Claude generates and content Claude has not seen before.